While reviewing a colleague's pull request, Mei notices that the block listing agent memory turns on no beta features at all. She wonders whether the memory feature's flag was forgotten, and how another flag would be added later.

The flag is already covered. The `anthropic_beta_memory_stores` data source in the Anthropic Terraform provider (public beta), which lists memory stores, always sends `agent-memory-2026-07-22` in the `anthropic-beta` header. Nobody has to write that value in the configuration.

For anything extra there is the optional `betas` argument, a List of String. Its values are sent in addition to `agent-memory-2026-07-22` and to the `betas` set on the provider itself, so they add to the header rather than replace it:

```hcl
data "anthropic_beta_memory_stores" "all" {
  betas = var.extra_betas
}
```

Mei can approve the change as written.